**Proxy impersonation in MCP tunnels**

Proxy impersonation is the risk that arises when one attacker obtains your tunnel token and also one of your TLS private keys. The proxy is the component in your network that terminates inner TLS and routes requests to your Model Context Protocol (MCP) servers, and an attacker posing as it could read MCP request payloads. For MCP tunnels on Claude Platform (research preview), securing both high-value secrets is your organization's responsibility rather than Anthropic's.